**I assumed every EFS onboarding on Bedrock starts by creating a fresh user profile. This customer has had one with us for ages, and they buy API access from us. Same steps?**

Two things change. A user profile is what identifies an end customer to Anthropic, and for Enterprise Frontier Safeguards (EFS) on Amazon Bedrock you don't always need a new one. If the customer already has a profile and is keeping it, mark that existing profile as eligible instead of creating another.

Separately, because this customer buys API access from your platform, set the profile's access type to `passthrough`. The two rules are independent, and your customer happens to match both, so apply both.